An internet service provider already operates HashiCorp Vault in its data center. A developer there is deploying network-diagnostics agents on a self-hosted Claude Managed Agents server and wants the logins those agents use to be stored in that Vault.

The settings file's `secret_store` section sends the secret of each new vault credential (a credential held in a Managed Agents vault) to an external manager. For HashiCorp Vault it needs a `type`, an `address`, a name `prefix` and a way to log in:

```yaml
secret_store:
  type: hashicorp_vault
  address: https://vault.internal:8200
  prefix: cma-server/prod/
  approle:
    role_id: <role-id>
    secret_id_file: /run/vault/secret-id
  #kubernetes: { role: cma-server }
  #token_file: /run/vault/token
```

Three login methods exist: `approle`, `kubernetes` and `token_file`. Exactly one must be set, which is why two are commented out above. To switch methods, the developer removes the `approle` block and enables one of the other lines.